Kwame is the Primary Owner of a manufacturer's Claude Enterprise plan. A colleague in IT asked him for the organization's audit logs, and his first idea was to click the "Export Data" button he had used before for conversations.

That button, under Organization settings > Data and privacy, starts the organization data export, which delivers conversation data and user data and is open to Primary Owners of Team and Enterprise plans. Audit logs have their own procedure. An Enterprise Primary Owner who wants to export them follows the Claude Help Center article "How to access audit logs" at https://support.claude.com/en/articles/9970975-how-to-access-audit-logs. Kwame holds the Primary Owner role on an Enterprise plan, so that procedure is the one addressed to him, and it's where he should go for his colleague's request.